npm, pip and similar caches stored under `LOCALAPPDATA` are gone by the next command when the Anthropic Sandbox Runtime (srt) runs with `windows.backend: 'mxc'`. Each command gets a separate MXC-owned folder that is removed once the command finishes, and neither the host nor later commands see what was written in it. A command can still write to the host's temp folder by giving its full path. The variables redirected this way by the experimental MXC backend are `%TEMP%`, `%TMP%` and `%LOCALAPPDATA%`.